"Quality not checked" is the label that `/claude-api latency-optimize` puts on results when a project has no eval to test output quality. Without an eval, no latency change to a Claude API application is called a win, and timing results are reported as directions. The label travels with the diff, the report and any commit message. No change is treated as safe while unchecked, and no seconds are quoted as a gain unless they were measured.